**Q: I've reviewed plenty of redlines, and I'm assuming policy-redraft aims for minimal changes rather than rewriting whole sections. True?**

True. The policy-redraft skill in the regulatory-legal plugin of Anthropic's anthropics/claude-for-legal repository sets a "smallest-possible edit" rule. Claude is to strike a word before a sentence, a sentence before a paragraph, and a paragraph before a section. Only the sections affected by the gap, meaning the shortfall the redraft is meant to close, may be touched, and the skill says not to restyle the policy. Every change also carries an inline comment explaining why it was made, so a reviewer sees the reason beside the markup.